**`isError: true`: returning MCP tool errors**

`isError: true`, returned with a text `content` message, marks an MCP tool error. The tool-design reference of the `build-mcp-server` skill (`mcp-server-dev` plugin) says to return errors this way instead of throwing exceptions that crash the transport, and to include enough detail for Claude to recover or retry differently:

```typescript
if (!item) {
  return {
    isError: true,
    content: [{
      type: "text",
      text: `Item ${id} not found. Use search_items to find valid IDs.`,
    }],
  };
}
```

The pointer to `search_items` turns a dead end into a next step.